**Q: Is Zoom's Meeting SDK for React Native its own JavaScript implementation of meetings, or is it built on something else?**

It is built on something else. According to the React Native Meeting SDK architecture notes in the partner-built Zoom plugin for Claude, kept in the anthropics/knowledge-work-plugins GitHub repository, the React Native package is a wrapper around Zoom's native Meeting SDKs. Your app imports `@zoom/meetingsdk-react-native` in JavaScript, but at the bottom of the stack sit the platform SDKs: MobileRTC on iOS and ZoomSDK on Android. The notes draw practical consequences from that wrapper design. Some options apply to only one platform, and numeric error codes that come from native code have to be read against the documentation of the platform that produced them.